The "Confirm Lifecycle Order" step of the Zoom plugin's Meeting SDK Linux runbook (in Anthropic's knowledge-work-plugins repository) sets out four stages:

1. Initialize the SDK and register event handlers.
2. Authenticate the SDK session/token.
3. Join or start the meeting or webinar with role-appropriate credentials.
4. Handle in-meeting events and network/media state updates.

Handler registration therefore belongs to the first stage, ahead of both authentication and joining.